Streaming (the streaming Messages API) and batching (the Message Batches API) are what the Claude API recommends considering for long-running requests, particularly any that exceed 10 minutes. A large `max_tokens` value belongs with one of them and should be avoided on an ordinary non-streaming call. The risk is on the network: some networks might drop an idle connection after a variable period, and the request can then fail or time out without Anthropic's response ever being received.